A librarian's nephew is building a tool server for the town catalog, where record numbers are random strings. He wants some way to tell the model to search first rather than invent a record number.

In the MCP TypeScript SDK, that hint goes in the `instructions` option when the server is created. The remote HTTP scaffold in the `build-mcp-server` skill, from Anthropic's mcp-server-dev plugin, shows the imports and constructor:

```typescript
import { McpServer } from "@modelcontextprotocol/sdk/server/mcp.js";
import { StreamableHTTPServerTransport } from "@modelcontextprotocol/sdk/server/streamableHttp.js";

const server = new McpServer(
  { name: "my-service", version: "0.1.0" },
  { instructions: "Prefer search_items before calling get_item directly — IDs aren't guessable." },
);
```

The first object holds the server's `name` and `version`. The second holds `instructions`, text that gives tool-use hints. Here it says to call the search tool before the fetch-by-ID tool, because IDs aren't guessable, which matches the catalog's problem.